`airport-city-search` is a component of Amadeus Travel Builder, the Claude plugin made by Amadeus. It is for writing application code for a unified airport and city typeahead, a search field that suggests matches as someone types, on the Amadeus Travel Builder APIs. The keyword search runs across both airports and cities, accepts a name or an IATA code, and ranks results by traveler traffic.